**Preventing a double run of an MCP upload tool**

Some tools that receive files from Claude must not execute twice for one upload. To guard against it, the MCP server records the upload's `requestState` as consumed through a single atomic write to storage shared by every instance, and holds that record until the value expires. A call that finds the record already set gets error `-32602`. Different strings can decode to identical sealed contents, so a server that seals its state records a random ID from inside the seal and not the string. The experimental MCP File Uploads and Downloads extension is the context for this rule.